**Age limit and image output: two of Anthropic's child safety commitments**

Anthropic's first-party consumer services, the ones Anthropic itself offers to consumers, are restricted to users 18 years and older. A second point concerns output: Claude does not produce photorealistic image or video output. Anthropic names both among its child safety commitments. A developer's own product built on Anthropic's API is a separate case, and one that lets minors interact directly with the models falls under the Guidelines for Organizations Serving Minors.